**One slow, expensive turn in the middle of a Claude Code session**

A single response that takes longer and costs more than its neighbors can be a prompt cache miss: Claude Code's request no longer matched content the API had cached, so part or all of it was reprocessed. The penalty is paid once, and then the changed prefix is cached. Possible causes are a model switch, an effort level change, fast mode, an MCP server connected or removed, a plugin enabled or disabled, a whole tool denied, compaction, many accumulated images, or a Claude Code upgrade. These are the actions that invalidate the cache, and most are avoidable during a task.